# Worked Example: Getting Only the Data Retention Exemption on Claude Platform

A logistics company runs an internal coding assistant from one Claude Platform organization. The organization already has Legacy zero data retention (Legacy ZDR) and doesn't have HIPAA readiness turned on. The team wants to try a Covered Model, meaning a model that requires data retention, from its existing Legacy ZDR workspace. The data retention exemption allows this for supported Covered Models. Anthropic has approved the company's application for Enterprise Frontier Safeguards (EFS, in beta), which also covers the exemption.

**Marking the organization.** In the Verification Portal, Anthropic's program application site, the administrator answers the setup prompts. Only employees use the assistant, so she marks the organization **Internal use**. She checks the selection carefully, because choosing **Customer use** or linking an organization is something that she couldn't undo herself.

**Leaving the terms.** The portal then shows the EFS terms. The company has no current plan for EFS or Enterprise Data Controls, and acceptance can't be reversed by the customer. She clicks **Finish without terms**. **Cancel** would have served if that button weren't shown. Her **Internal use** answer is kept, no new organization is created, and the company can still accept the terms later.

**Testing the result.** A developer sends a request to a supported Covered Model from the Legacy ZDR workspace in that organization. The request succeeds, which shows that the exemption applies. Without the exemption, it would have failed with a data retention error. The developer picked a supported model on purpose, because a model that the exemption doesn't support fails with that same error.